**`availableModelsMatch` in Claude Code**

`availableModelsMatch` chooses how entries in `availableModels`, Claude Code's list of selectable models, match model IDs. With `"prefix"`, the default, a model ID entry permits its version and any ID that extends it with another segment. With `"exact"`, it permits only the named version, so `"claude-opus-5"` allows Opus 5 but not `claude-opus-5-5`. The key requires Claude Code v2.1.283 or later and belongs in managed settings. Claude Code ignores it, with a warning, in user, project and local settings and in `--settings`.

```json
{
  "availableModels": ["claude-opus-5"],
  "availableModelsMatch": "exact"
}
```